Engineers at a solar-installation firm use a Claude-based sizing calculator, and the product owner wants to know how often it actually runs code. A first attempt scanned reply text for anything resembling a script, which proved unreliable.

The Claude API reports code execution tool usage directly in the response. Inside the `usage` object, `server_tool_use` holds a `code_execution_requests` field:

```json
{
  "usage": {
    "input_tokens": 105,
    "output_tokens": 239,
    "server_tool_use": {
      "code_execution_requests": 1
    }
  }
}
```

Logging `usage.server_tool_use.code_execution_requests` beside the token counts answers the question. The field counts requests and is not a price. Without `web_search_20260209` (or later) or `web_fetch_20260209` (or later) in the request, code execution is billed by execution time, and a request with files is billed for that time even if the tool is not called.